An aquarium has two overnight agents misbehaving in opposite ways. The feeding-log agent has gone silent and its schedule shows as paused, although nobody paused it. The water-quality agent reports success every night while its summary never arrives.

Both are scheduled deployments on a self-hosted Claude Managed Agents server. For the first, suspect a dependency: when something a schedule uses, such as a vault, is archived or missing, the server refuses the run and pauses the schedule too. Using the server API key, list the runs that have errors and work from each error toward the fix.

The second case comes from how success is counted. A run is a success the moment its session starts, even when a model call fails afterward. Reading the session history is the way to confirm whether the agent completed the work.